**Q: We're migrating an agent off Claude Haiku 4.5. It benefited from the remaining-token updates the API injected. Will a newer model get those too? If not, how do I give it a budget?**

It won't. Those updates are context awareness tags, which the Claude API injects to tell a model its total and remaining context window, and only Claude Sonnet 4.5 and Claude Haiku 4.5 receive them. No other Claude model gets the tags.

The way to give a model an explicit budget is task budgets. Two conditions apply: task budgets are in beta, and they work only on models that support them. Confirm that your migration target is a supported model before you design the agent around a task budget.